What exactly did the agent pass to that tool, and what came back? A developer of a warehouse route-planning agent sees a call finish in his terminal but not its contents, and when he tries to read an earlier step, new output keeps arriving.

In the terminal view of `ant beta:sessions connect` (`ant` CLI 1.32.0 or later), Ctrl+O shows or hides detail for the Claude Managed Agents session: tool inputs and results, token usage, and status events. To have detail on from the start, he passes `--verbose` or its short form `-v`:

```bash
ant beta:sessions connect sesn_011CZkZAtmR3yMPDzynEDxu7 --verbose
```

Page Up and Page Down move through the transcript. Scrolling up pauses following, so the earlier step stays in place while he reads it. Pressing End resumes following the live session.